A nightly CI job that Olu maintains starts an agent on one runner and picks the conversation up on another. The main conversation comes back intact on the second runner, but the files for the helper agents are absent.

Olu's setup uses a Claude Agent SDK `SessionStore`, an adapter that mirrors transcripts to shared storage so that another host, running from a matching working directory, can resume the session. When the SDK resumes from the store, it calls the adapter's `listSubkeys` method to restore subagent files. That method is optional, and without it only the main transcript is materialized.

The fix is to implement `listSubkeys` in TypeScript, or `list_subkeys` in Python. The TypeScript method takes a key with `projectKey` and `sessionId` and returns `Promise<string[]>`. Subagent transcripts are mirrored under `subpath: "subagents/agent-<id>"`.